`computer_toolset_20260801`, the Claude computer use toolset with 17 member tools, can be used in Anthropic's reference implementation (`computer-use-demo` in the `anthropics/claude-quickstarts` repository). First pick a model that supports the toolset, such as `claude-opus-5-6`. Then, in the web interface's sidebar, select the toolset under **Tool Versions**. The model choice matters: Claude Opus 4.7, Claude Opus 4.6, Claude Sonnet 4.6 and Claude Opus 4.5 support computer use only through the earlier `computer_20251124` version, which requires a beta header.